**Expected API endpoints in the well-structured prompt example**

The well-structured REST API prompt example for Claude Code in Anthropic's guide "Scaling agentic coding across your organization" lists every expected endpoint with its HTTP method, path and purpose. The routes fall into three groups: `/api/auth`, `/api/users` and the admin-only `/api/admin/users`.

```
POST   /api/auth/register         - Register new user
POST   /api/auth/login            - User login
POST   /api/auth/logout           - User logout
POST   /api/auth/refresh          - Refresh JWT token
POST   /api/auth/forgot-password  - Request password reset
POST   /api/auth/reset-password   - Reset password with token

GET    /api/users/profile         - Get current user profile
PUT    /api/users/profile         - Update current user profile
DELETE /api/users/profile         - Delete current user account
PUT    /api/users/change-password - Change user password

GET    /api/admin/users           - List all users (admin only)
GET    /api/admin/users/:id       - Get specific user (admin only)
PUT    /api/admin/users/:id/status - Update user status (admin only)
DELETE /api/admin/users/:id       - Delete user (admin only)
```